**Gateway outages and grant removal in openshell-policy**

Removing a network grant as unused is unsound if the logs for that period have holes. The openshell-policy reference in anthropics/claude-quickstarts handles this in its collector, `agentpolicy collect-audit`, which retries when the OpenShell gateway goes silent and uses its saved cursors to see what the outage cost. If a cursor is lost, through a gateway restart or a buffer that moved on, the collector replays the remaining buffer, where double counting only overstates use. A lost cursor, or lines the gateway says it skipped, leaves a marker that makes `shrink` refuse the window. The marker is called `audit_gap`.